**One reasoning value, several Claude models**

An application that sends traffic to both `claude-opus-4-8` and `claude-sonnet-5-5` may be tempted to share a single reasoning configuration between them. The effect of a given value is defined per model in the Claude API, so the shared value needs to be checked against each model separately. The field that carries this configuration is named `thinking`. A response shows how many tokens the reasoning used through `thinking_tokens`:

```json
{
  "usage": {
    "input_tokens": 64,
    "output_tokens": 505,
    "output_tokens_details": {
      "thinking_tokens": 163
    }
  }
}
```

Here 163 of the 505 billed output tokens went to thinking.